An accountant at a furniture retailer disputes a line in the company's weekly recap email, which says she did something in Claude on a day she was away. The developer who built the recap confirms that her email address is on the event.

Both can be right. In the Compliance API Activity Feed, an `actor` with type `user_actor` normally appears when a signed-in claude.ai or Claude Console user took the action. It carries `email_address`, `user_id`, `ip_address`, and `user_agent`.

The label is not proof that the person acted, though. Processes that Anthropic runs on a user's behalf can be recorded as `user_actor` for that same user, instead of as `system_actor`, the type for automated background processing. The recap is more accurate if it describes such events as recorded under her account, and avoids wording that says she personally performed them.